**Finding a tool by subject in the Brightflag plugin for Claude**

The Brightflag plugin in the Claude marketplace provides eighteen tools. Their names indicate their subjects, so a reader who knows the topic of a question can narrow the candidates quickly.

If the question concerns an invoice, four tools apply by name. The plugin has `search_invoices` for invoices in the plural, and `get_invoice`, `get_invoice_review` and `get_invoice_workflow` in the singular.

When the topic is a legal matter, look to `search_matters`, `search_matter_attributes` and `list_matter_categories`. A question that mixes a matter with its spending points to a different tool, `get_matter_spend_and_budget`, which belongs with the spend tools.

For spending, budgets or rates, the group has five members. Besides `get_matter_spend_and_budget`, it contains `get_spend_configuration`, `get_spend_overview`, `search_cost_center_budgets` and `search_timekeeper_rates`.

Questions about departments, entities, geos, users or vendors each match a listing tool: `list_departments`, `list_entities`, `list_geos`, `list_users` and `list_vendors`. One more tool, `resolve_filter_name`, names filters as its subject.

Sorted by prefix instead, the same Brightflag tools divide into six that begin with `get_`, six with `list_` (the five above plus `list_matter_categories`), five with `search_`, and one with `resolve_`. Sorted by subject, they divide into four invoice tools, three matter tools, five spend, budget and rate tools, five further listing tools and `resolve_filter_name`.